**Newer desktop policies and fixed telemetry labels**

Hannah manages IT for a design studio whose staff use Claude Desktop through the Claude apps gateway. Two items are on her list. She wants to control the desktop app's newer policy switches from the gateway, and she wants usage data to arrive already tagged so that her dashboard can tell it apart from other traffic.

Both were addressed in Claude Code 2.1.281 on September 23, 2026. That release added gateway support for newer Claude Desktop keys in `desktop` policy blocks, including `blockReadsOutsideWorkingDirectories` and `disableBypassPermissionsMode`, so Hannah can place those keys in her `desktop` block. The same release added `telemetry.resource_attributes` to the gateway config. It puts fixed labels on the telemetry of Claude Desktop and of `/login` sessions, which gives her the tags she needs by editing the gateway config.